Ross McNairn, CEO of Wordsmith, predicted in Anthropic's case study on his legal technology company that in-house legal will effectively become "the tendrils that spread through the entire company and accelerate every single team." He asked readers to imagine a lawyer on demand, instantly available whenever needed, perfectly personalized and controlled for their company. In that scenario, McNairn said, the role of legal could be 100x more impactful than it currently is.